**Controlling which tools Claude Code may use without asking**

*Question:* I'm new to Claude Code. How do I tell it which tools are fine to run, which need my approval, and which are off limits?

*Answer:* Run `/permissions`, or its alias `/allowed-tools`. It manages the three kinds of tool permission rules: allow, ask, and deny. The command opens an interactive dialog in which you can browse the existing rules by scope, add a rule or remove one, and manage your working directories.

The Claude desktop app is an exception. There you edit your settings files to change these rules instead of using the dialog. A first session in a repository is a good time to set your approval rules.